The source-management skill belongs to the Enterprise Search plugin in Anthropic's GitHub repository anthropics/knowledge-work-plugins, at `enterprise-search/skills/source-management/SKILL.md`. It manages the connected MCP sources, meaning company tools reached through MCP servers, that enterprise search draws on. Its four jobs are detecting available sources, guiding users to connect new ones, handling source priority ordering and managing rate-limit awareness. Its frontmatter marks it as not invocable by users:

```
name: source-management
user-invocable: false
```